A dashboard built for a language-tutoring startup claims that the company spent a hundred times more on the Claude API last week than finance expected. The developer had pulled spending from the Usage and Cost Analytics API, summed the `amount` field, and printed a dollar sign in front of the total.

The endpoint `GET /v1/organizations/analytics/cost` returns its amounts in cents. A summed amount of 2500 therefore means $25, and the dashboard has to divide by 100 before showing dollars:

```python
# Python; total_amount is the sum of `amount` across the cost rows
dollars = total_amount / 100
```

The unit carries into anything computed from these rows. Dividing a cost amount by a token count from `GET /v1/organizations/analytics/usage` produces cents per token, so a derived rate also needs converting before anyone compares it with a figure expressed in dollars.